**I figured Claude Sheets was pretty bare-bones and had no pivot tables. Am I wrong?**

You are, at least as of its general availability. When Anthropic announced that Claude Sheets, its feature for spreadsheets that Claude builds and that you and your team can keep editing, was generally available, it said users also get pivot tables, filter views, more functions and room for larger sheets. Those additions came alongside four named features in the same announcement: connected sheets, dynamic sheets, custom visuals and walkthroughs.